**"Deploy a certificate from the new CA" on a Claude Enterprise MCP tunnel**

"Deploy a certificate from the new CA" is the fourth step in replacing the certificate authority (CA) of a server certificate that you supplied. It consists of renewing the server certificate from the new CA on every install and checking the result against the new `ca.crt`, the new CA's certificate file. The step has a prerequisite: working with an Owner (Owner or Primary Owner), you must already have added the new CA to the tunnel.